A developer who wants to run an agent without operating its loop, its sandbox or the infrastructure beneath them can leave all three to Anthropic. What remains for that developer is describing the agent itself: what it should do and what it is equipped with. The Claude Platform offering that divides the work this way is called Claude Managed Agents, a hosted service in which Anthropic handles execution and the developer handles the definition.